A data-analysis notebook assistant has a quiet error handler: on any 400, it removes the reasoning blocks from history and tries again, logging nothing. Its storage layer also wraps long lines and cuts text to fit a column. Errors on Claude Mythos 5.1 appear and vanish with no trace.

These paths are hidden edits under preserved thinking, the Claude API check that ties each `thinking` block's `signature` to the conversation that produced it on models such as Claude Mythos 5.1. The developer should read the thinking-handling code for four behaviors: filtering `thinking` or `redacted_thinking` blocks, reordering them, storing their text truncated or re-wrapped, and retrying a 400 by stripping them without recording that it happened.

The storage behavior deserves separate attention, because a modified thinking block causes its own 400 error. Blocks should be stored and replayed verbatim, and any retry that strips them should be recorded.